The Microsoft Foundry portal, at https://ai.azure.com/, is where you provision the Azure resource that Claude Code will use. In the portal, create a new resource and write down its name. Next, create deployments for Claude Opus, Claude Sonnet and Claude Haiku, and record the name you give each deployment. Those deployment names matter later, because you set them as Claude Code's model variables.